A game developer, Tomás, keeps two Claude Code sessions open: one on the physics engine and another, named `assets`, on the art pipeline. He wants the first to pass a question to the second without copying text between windows.

Claude Code 2.1.232 added a way to do that from the prompt. Typing `@` lets him mention another Claude session by name, and Claude then uses the `SendMessage` tool to reach that session directly.

The release also removed a confirmation step. Earlier, `SendMessage` asked to confirm with a ref before delivering to a bare name. With 2.1.232, it began delivering straight to a bare name when that name exactly matches one live session. If `assets` is the exact name of a single live session, Tomás's message goes through without that question.